**Will an MCP server tell my client when its tools change?**

*I remember servers just pushing a "tools changed" message whenever they liked. Does my Model Context Protocol 2026-07-28 client get that automatically?*

Not without asking. The message is `ToolListChangedNotification`, with method `notifications/tools/list_changed`, and it goes from server to client to report that the list of tools the server offers has changed. Under the 2026-07-28 schema it arrives only on a `subscriptions/listen` stream, and only if your client requested it through the `toolsListChanged` filter field. It is also an optional notification. The server's `notifications/subscriptions/acknowledged` message lists the requested types it agreed to honor, so check there for `"toolsListChanged": true`.